`baseURL`, `timeout`, and `serverTools` are three further parameters of the `ClaudeLanguageModel` initializer, accepted in addition to `name` and `auth`. `ClaudeLanguageModel` is the entry type of Claude for Foundation Models, a beta Swift package that makes Claude available in Apple's Foundation Models framework. When `baseURL` is left unset, its value is `https://api.anthropic.com`. The `serverTools` parameter concerns server-side tools.